**Q: Oops, I launched an ultrareview in Claude Code on the wrong branch and killed it after a minute. I assume I get that free run back?**

No, that run is spent. Ultrareview (`/code-review ultra`, Claude Code's research-preview cloud code review) counts a run once its cloud session starts. A review that you stop early, or one that fails to complete, still uses up one of the 3 one-time free runs that Pro, Max, and Ultra accounts receive. Paid reviews are treated differently: if the review was being billed rather than drawing on a free run, you pay only for the portion that actually ran before it stopped or failed.